Evaluating AI-assisted work and disseminating it responsibly, deciding with confidence when and how to work with AI effectively, collaborating with practical skill, and approaching AI interaction through a thoughtful framework are four things a person can set out to learn together. They are the intended end results of "AI Fluency: Framework & Foundations", a course offered on Claude Academy.